**Plugin downloads fail behind the office proxy**

Ravi does IT support for an engineering office where developer machines set one proxy variable, `ALL_PROXY`, and no others. After Claude Code was updated, developers told him that adding a plugin marketplace and installing plugins had both started failing.

The likely cause is how the proxy handles CONNECT requests. Claude Code 2.1.325 (November 13, 2026) changed plugin marketplace and plugin downloads to use a CONNECT tunnel when `ALL_PROXY` is the only proxy set. A proxy that refuses CONNECT makes those downloads fail.

Ravi checks two things: that `ALL_PROXY` really is the only proxy configured on the affected machines, and whether the office proxy refuses CONNECT. If both are true, the proxy has to accept the CONNECT tunnel for these downloads to go through.